**Subject** is an optional field in the connect form for a Claude Tag Google service-account connector, the kind added through the **Custom connector** entry with a GCP service-account key. It takes the email address of a user to impersonate via domain-wide delegation. Although the field is optional, an admin should set it when Claude needs Google Workspace data, meaning Drive, Calendar, Gmail, or Docs.